**Our Claude assistant only does legal research. Surely a single-domain tool is non-promptable?**

Covering one field doesn't make it so. An assistant limited to a single area, such as legal research, is still a promptable offering if end customers (your own customers) can ask in their own words and get Claude's answers as written.

Classification on Claude Platform turns on what end customers can enter and what they get back. A non-promptable offering reliably limits the instructions, the output, or both, with the product enforcing the limit. A legal research assistant with free-text questions and answers shown as Claude wrote them is promptable, so each end customer has to be eligible for Enterprise Frontier Safeguards (EFS) when you first serve them with EFS.